All five values of the effort parameter work on Claude Sonnet 5.5: `low`, `medium`, `high`, `xhigh` and `max`. Effort, sent as `output_config.effort` in the Messages API, controls how many tokens the model spends. Begin with `high` unless the workload is agentic or latency-sensitive. Chat and other latency-sensitive work should begin with `medium` or `low`. Keep `xhigh` and `max` for cases where your evals show a gain in quality.